A 14-day Pro trial comes with each new Coinversa account, and the account itself costs nothing. Having one is a requirement for using Coinversa Pulse, a plugin in the Claude marketplace that supplies crypto, stock, gold and oil trading data from Hyperliquid. The sign-in happens when the user connects the plugin to Claude.